**Cosign printed `tuf refresh failed` while I was verifying the MCP tunnel chart for Claude Enterprise. That looks like a network hiccup, so I can skip verification and install anyway, right?**

No. A Claude Enterprise MCP tunnel chart or image that fails release verification shouldn't be installed or run, and that includes a failure with this error. You need a verification that passes first.

There are two ways past `tuf refresh failed`. One is to allow the connection to `tuf-repo-cdn.sigstore.dev` from the machine where you run cosign. The other is to do the verification from a different machine. Hold off on deploying the chart or starting the image until cosign verifies it.